# Worked example: trimming Claude Haiku 5.5 reasoning on Google-managed Google Cloud

A developer labels product reviews by topic with Claude Haiku 5.5 on Claude Models on Google Cloud (Google managed). She uses adaptive thinking, in which Claude judges per request whether reasoning would help and how much to do, and she wants less of it on short reviews.

**Is the model covered?** On this platform, adaptive thinking works through the Messages API for 17 models:

| Family | Versions |
| --- | --- |
| Claude Fable | 5.2, 5.1, 5 |
| Claude Mythos | 5.2, 5.1, 5 |
| Claude Opus | 5.6, 5.5, 5, 4.8, 4.7, 4.6 |
| Claude Sonnet | 5.6, 5.5, 5, 4.6 |
| Claude Haiku | 5.5 |

Claude Haiku 5.5 is in the last row.

**Which API does she call?** The Messages API is her one listed route. Managed Agents isn't listed for adaptive thinking on the Google-managed option, nor on Microsoft Foundry under either host, Anthropic or Azure. The Anthropic-managed Google Cloud option differs, because it lists both APIs.

**Which control reduces thinking?** Her first idea is a prompt line asking Claude to answer without deliberating. Claude Haiku 5.5 is one of three models where prompting is an unreliable way to cut thinking; the others are Claude Fable 5.2 and Claude Sonnet 5.5. On these she should lower effort, the calibrated setting that steers how much Claude thinks.

**How does she check the result?** She runs the same reviews before and after the change and reads `thinking_tokens` from each response's usage, which has this shape:

```json
{
  "usage": {
    "output_tokens": 505,
    "output_tokens_details": {
      "thinking_tokens": 163
    }
  }
}
```

She also compares latency and label quality, since less thinking can hurt tasks that need it.